The suffix pattern `*File`, written as `aws-external-anthropic:*File` in an IAM policy for Claude Platform on AWS, matches both too little and too much. It catches `CreateFile`, `GetFile`, and `DeleteFile` but skips `ListFiles`, whose name ends in "files". Because IAM matches actions without regard to case and "Profile" ends in "file", it also sweeps in `CreateUserProfile`, `GetUserProfile`, `UpdateUserProfile`, and `DeleteUserProfile`. Listing `CreateFile`, `GetFile`, `ListFiles`, and `DeleteFile` individually limits a grant or a deny to the Files API.